To keep inboxes sorted, a developer of a sheet-music annotation helper entered her tester as `name+test@example.com`. The tester's Claude account uses `name@example.com`, and the approval page keeps turning him away.

The **Test users** list of a Linked billing app on Claude Platform (beta) matches addresses exactly against the Claude account's address. Letter case is the one thing ignored, so `Name@Example.com` would match `name@example.com`. A plus suffix is not ignored: `name+test@example.com` and `name@example.com` count as two different addresses. The fix is to add the address that is actually on his account and click **Save changes**. She should also watch the limit, since the list holds up to 10 people. Each app has its own list, so a second app needs its testers added separately.